On Friday, a consultant named Wei began a long refactor in Claude Code under his Claude subscription, with the experimental option that has Claude script its tool calls. On Monday he plans to pick the same conversation up through his client's Amazon Bedrock account, possibly with the option off.

Two limits of Code Mode, the feature in which Claude writes JavaScript to make tool calls, block that plan. First, a Code Mode session can be resumed only with Code Mode on, so Wei needs `CLAUDE_CODE_EXPERIMENTAL_CODE_MODE` set to `1` again. The line near the top of the session says so:

```text
Code Mode (experimental) is on · this session can be resumed only with Code Mode on
```

Second, once a Code Mode session has run with a Claude subscription or a Console account, it can't be resumed on a cloud provider such as Amazon Bedrock. Wei continues Friday's session on his subscription.